An operations engineer starts one of the tool servers for his company's storefront agent on a shared machine. It answers fine locally, but a colleague on another computer cannot reach it, and he suspects a broken network setting.

The behavior is deliberate. The reference MCP servers in the `anthropics/commerce-agents` repository bind to loopback, the address reachable only from the same machine. They do so unless an environment variable states that an authenticating gateway is in front of them. The function `enforce_local_only_bind` in `commerce_common/mcp_server.py` enforces the rule.

These reference servers take the principal, the user or merchant they act for, from their environment, whereas a production server takes it from the request. To serve other machines, he first places an authenticating gateway in front of the server and then sets the environment variable that declares the gateway is there.